**Telling Claude Files API errors apart by status**

A 400 status from the Claude Files API is attached to two of its documented error codes, so the `error_code` value is needed to separate them: it may read `file_not_downloadable` or `storage_quota_exceeded`. Status 404 is attached to one documented code, `file_expired`. Those three values are the error codes listed for the Files API.